Bring in the cloud team when it's time to link a bucket for offering Enterprise Frontier Safeguards (EFS) on Claude Platform. A portion of setting up customer-owned storage happens inside the company's cloud account, on both the Claude Console route and the Admin API route. On the Console side, open platform.claude.com/data-controls/retention, make sure **Organization** is selected at the top of that Data retention page, and look under **Storage destinations** for the flow called **Connect storage**.